**Q: In a `/draft-offer` draft, negotiation advice goes under Terms with the start date and so on, right?**

No, the template keeps those apart. In the `/draft-offer` skill of Anthropic's HR plugin (`human-resources`), which drafts offer letters, the Terms section has four lines:

```markdown
### Terms
- **Start Date**: [Date]
- **Reports To**: [Manager]
- **Location**: [Office / Remote / Hybrid]
- **Employment Type**: [Full-time, Exempt]
```

Negotiation advice belongs in a separate section at the end, Notes for Hiring Manager. That section holds negotiation guidance if needed, comp band context (how the offer relates to the pay range for the role and level), and any flags or considerations.